**Reading a row: colors, columns and type in the tres-recon-gaps table**

In the dashboard generated by tres-recon-gaps, a skill of the TRES Finance plugin for Claude Code, each asset's table has 8 columns, and their styling carries information.

- **Wallet** puts the name on top and the short address underneath. A click on the address copies it to the clipboard and brings up a toast notification.
- **Platform** comes second.
- **Fiat gap (USD)** and **Token gap** carry a sign and appear in blue or red.
- **On-chain bal.** and **Calculated bal.** are unsigned and shown in a dim color.
- **Pending txs** displays an amber badge if the count is above 0, and "—" if it is not.
- **Actions** closes the row.

The table never shrinks below 900px, which allows horizontal scrolling on a narrow viewport.

Five accent colors have assigned meanings across the page:

| Color | Hex | Meaning |
|---|---|---|
| Blue | `#4f8ef7` | positive gap or INFLOW |
| Red | `#f7614f` | negative gap or OUTFLOW |
| Purple | `#9d7fea` | auto-fill actions |
| Amber | `#f5a623` | pending warning |
| Green | `#3ecf8e` | success toast |

These accents sit on a dark financial theme, with `#0d0f12` as the background and `#13161b` for surface cards. Numbers and addresses are set in IBM Plex Mono, while body and UI text use DM Sans and headings use Syne. The page loads the three from Google Fonts and falls back to system-ui if they are unavailable.